**What does a successful workspace member removal look like?**

I'm building a mock for our tests so they don't hit the real Claude API. Could someone show a realistic success response for removing a user from a workspace, IDs included?

**Answer:** Here is an example HTTP 200 response from the Claude API's beta Delete Workspace Member endpoint, `DELETE /v1/organizations/workspaces/{workspace_id}/members/{user_id}`:

```json
{
  "type": "workspace_member_deleted",
  "user_id": "user_01WxYzAbCdEfGhJkMnPqRsTu",
  "workspace_id": "wrkspc_01AbCdEfGhJkLmNpQrStUvWx"
}
```

In this example the user ID begins with `user_` and the workspace ID begins with `wrkspc_`, so fixtures with those prefixes will resemble it. Keep `type` fixed at `"workspace_member_deleted"` in your mock, since it always has that value for Workspace Members.